`Read` deny rules in Claude Code name files that are denied, as in this configuration for server-managed settings on Claude for Teams or Claude for Enterprise:

```json
{
  "permissions": {
    "deny": ["Read(./.env)", "Read(./.env.*)", "Read(./secrets/**)"]
  }
}
```

With these rules alone, programs such as scripts and MCP (Model Context Protocol) servers can still open the denied files. An organization that wants to limit which MCP servers its developers can run sets a managed MCP allowlist.